**After streaming with the Claude Java SDK, some tool calls in my accumulated message have `{}` as their input, even though the tool needs arguments. What's happening?**

An empty object can mean the real input was unusable. `MessageAccumulator`, the Claude Java SDK helper that builds the final message from stream events, returns `{}` for tool input in two cases: the input was cut off, or it isn't valid JSON. The call still shows up in the message, so code that executes every tool call it finds would run the tool with no arguments.

Make two checks before running a tool. Look at `stopReason()` on the message from `accumulator.message()` to see why the response ended. Then inspect the input itself and confirm that it contains the values your tool needs.